Both Claude Managed Agents (beta) environment types place memory stores at `/mnt/memory/`. Anthropic mounts them at that path in a cloud environment. In a self-hosted sandbox, they are downloaded to it and the worker, your tool-executing program, keeps them synced. Self-hosting does not confine them to your side: memory stores and skills reach Anthropic either way. On Claude Platform on AWS and Claude Models on Google Cloud (Anthropic managed), only cloud environment sessions can use memory stores.